**New to prompt caching here. After Claude summarizes my chat history, where does a cache marker go if I want it right after the summary?**

Put `cache_control` on the compaction block itself. With on-demand compaction on the Claude API (beta, header `compact-2026-09-04`), a request with the `compaction` parameter returns one `compaction` block containing the summary text and a signature. That block goes first in `messages` on later requests, replacing the messages it summarizes.

In prompt caching, `cache_control` marks a cache breakpoint. Set on the compaction block, it places the breakpoint after the summary. Leave the block's `content` and `signature` as the API returned them, because changing either one produces a 400 error.